Friday afternoon, a catalog for an outdoor-gear shop is nearly ready to publish. Of the thousands of product blurbs generated in bulk, three for hunting knives came back declined. The developer is about to queue another asynchronous job for just those three, and the launch would wait on it.

A second batch is optional. In Claude Message Batches, a request that a safety classifier declines returns as `succeeded` with stop reason `refusal`, and the developer must send it to another model. When only a few are refused, they can go as normal Messages API requests, which skips the wait of batch processing.

He looks up the three prompts by `custom_id` in his own records, since batch results omit the request, and sends each directly to a model such as `claude-opus-4-8`. The settings must fit that model, and any cache write is paid again.